Moving through a long list of Workspaces on the Claude API works by naming an object ID as a position marker, called a cursor. On the beta List Workspaces endpoint, `GET /v1/organizations/workspaces`, a caller who wants the results that directly follow a given object passes its ID as `after_id`. A caller who wants the results that directly precede it passes the ID as `before_id`. Both are optional strings, though requests filtered by `user_profile_ids[]` can only go forward with `after_id`.